Every month Tomasz, a finance controller at a subscription software firm, explains again that "active customer" has a specific meaning in his company. He wants an AI agent to use the same definitions and procedures as his colleagues, not its own guesses. The DataHub plugin in the Claude marketplace is aimed at this problem. DataHub's MCP server surfaces curated knowledge, meaning material the organization has written and maintained: runbooks, FAQs, business definitions and vocabularies. According to DataHub's listing, the purpose is that AI agents operate with the same shared understanding as an organization's teams. If Tomasz's company keeps its definition of "active customer" among that curated knowledge, an agent connected through the DataHub plugin can surface it while working with the data.